Hana set `attributionProject` in Claude Code so her usage would be grouped under her team's claude.ai Project, but nothing shows up there in the reports. Her shell profile points `ANTHROPIC_BASE_URL` at a custom address.

That alone prevents it. Claude Code sends the key's Project to Anthropic only when a session satisfies every one of these conditions:

1. The user signed in with a claude.ai account.
2. Claude Code uses the Anthropic API provider itself. An LLM gateway, a Claude apps gateway or a custom `ANTHROPIC_BASE_URL` disqualifies the session, and so does being set to use Amazon Bedrock, Claude Platform on AWS, Google Cloud's Agent Platform or Microsoft Foundry.
3. The session isn't a cloud session; those follow a rule of their own.
4. `CLAUDE_CODE_ATTRIBUTION_HEADER` isn't set to `0`.

The feature also requires Claude Code v2.1.305 or later and a Claude Enterprise organization eligible for Project tags.